**I upgraded GKE to 1.36.3-gke.1767000 for our self-hosted Claude Managed Agents migration. How can I tell the new Agent Sandbox API is live? My first check returned a webhook error.**

Request all four resource types explicitly at `v1beta1`, in the sandbox namespace `cma`:

```bash
kubectl -n cma get sandboxes.v1beta1.agents.x-k8s.io,sandboxclaims.v1beta1.extensions.agents.x-k8s.io,sandboxtemplates.v1beta1.extensions.agents.x-k8s.io,sandboxwarmpools.v1beta1.extensions.agents.x-k8s.io
```

The signal is a run with no error. Continue to the next step, editing the sandbox values files, as soon as you get one. If your message was a `conversion webhook` error and it appeared in the first few minutes, run the command again.